Calling `client.organization.plugins.list` with `owner_type="organization"` in the Python SDK returns the plugins in a Claude Enterprise organization's own marketplaces, newest first. The client below reads an Enterprise Admin API key from `ANTHROPIC_API_KEY`.

```python
client = anthropic.Anthropic()

plugins = client.organization.plugins.list(owner_type="organization", limit=20)

for plugin in plugins:
    print(f"{plugin.id}: {plugin.name}")
```

The loop fetches more Plugins API pages automatically as needed, so `limit=20` sets the page size and does not cap the total.